**With Voyage embeddings I can skip the full cosine formula and just take the dot product, right?**

Yes. According to the Voyage AI embeddings guide in the Claude Cookbooks, Voyage embeddings are normalized to length 1, meaning every vector has unit length. For such vectors, cosine similarity is essentially the same as the dot product. The guide computes the similarity in Python with NumPy, where `embd1` and `embd2` are two embedding vectors:

```python
import numpy as np

similarity = np.dot(embd1, embd2)
# Voyage embeddings are normalized to length 1, therefore cosine similarity
# is the same as dot-product.
```

The shortcut rests on that normalization, which the guide states for Voyage embeddings specifically.